Skipping confirmation prompts for a GitHub MCP server that you trust takes two declarations in the Claude Managed Agents beta: the server itself in `mcp_servers`, and a toolset entry for it in `tools`. With the Python SDK:

```python
agent = client.beta.agents.create(
    name="Repo Assistant",
    model="claude-opus-5-6",
    mcp_servers=[{"type": "url", "name": "github", "url": "https://mcp.example.com/github"}],
    tools=[
        {"type": "agent_toolset_20260401"},
        {"type": "mcp_toolset", "mcp_server_name": "github",
         "default_config": {"permission_policy": {"type": "always_allow"}}},
    ],
)
```

The prompts stop because the `mcp_toolset` carries the `always_allow` permission policy, which is unsuitable for any server that you don't trust.